**Q: We use Xero, not QuickBooks. My understanding is that when Anthropic's Small Business plugin asks for "a ledger," Xero counts just as much. True?**

True. The plugin's connector map writes its gates (a skill's connector requirements) as categories rather than vendors, and no vendor ranks above another; its vendor lists are simply alphabetical. A ledger is any of MYOB, NetSuite, QuickBooks, Xero or Zoho Books. A payments connector is any of PayPal, Square or Stripe. A CRM is any of HubSpot, Monday.com, Salesforce or Zoho CRM. A storefront is either Shopify or Square, the connectors that hold orders and stock. Capability differences between connectors are noted separately, as statements of what each one holds and not as a ranking.